**`anthropic.types.MessageParam` in the Anthropic Python SDK v2**

`anthropic.types.MessageParam`, the message type for Claude API requests, was one `TypedDict` in v1 of the Python SDK and is a union of three role types in v2. The beta `anthropic.types.beta.BetaMessageParam` is a union too. Both work in annotations such as `list[MessageParam]`, but calling or subclassing either raises a `TypeError`. Write a dict instead of a call:

```python
# Before
message = MessageParam(role="user", content="Hello")

# After
message: MessageParam = {"role": "user", "content": "Hello"}
```

To subclass, use a role type such as `UserMessageParam`. Existing dict literals need no change.